**What to hand over once the AWS work is done**

The cloud team at an insurance broker has finished its part, and Lucia, who deploys Microsoft 365 add-ins, asks which values she needs from them and whether she must switch anything on herself.

For the Bedrock path of the Claude Office add-in, configured with Anthropic's claude-for-msft-365-install plugin, two captured values go in the manifest, the `manifest.xml` file deployed through M365 Admin Center:

- `aws_role_arn`, in the form `arn:aws:iam::<account>:role/ClaudeBedrockAccess`
- `aws_region`, a region with Claude model access, usually `us-east-1`

She also adds `entra_sso=1` when generating the manifest. That setting makes the add-in acquire the user's Entra ID token, and Bedrock needs this token as the STS web identity: the role's trust policy allows `sts:AssumeRoleWithWebIdentity` for the Entra OIDC provider. Because `entra_sso=1` is set, Azure admin consent is required too, and the wizard continues to that step next.